A tool loop with thinking on the Claude API alternates between Claude's tool calls and requests in which the application returns tool results. Prompt caching of the conversation history happens when a request holding those tool results is sent. What gets cached at that point includes the thinking blocks in the history, meaning the blocks of reasoning that Claude produced earlier. Those cached blocks count as input tokens whenever they are later read.